**Q: I came across something called claude-md-improver in Anthropic's plugin repo. What does it actually do?**

It is a skill in the CLAUDE.md Management plugin, which lives at `plugins/claude-md-management` in the GitHub repository anthropics/claude-plugins-official. CLAUDE.md files hold the project context that Claude Code works from, and claude-md-improver audits, evaluates and improves those files across a codebase so that Claude Code has optimal project context.

The skill does four things in order. It scans the repository for all CLAUDE.md files, evaluates their quality against templates, outputs a quality report, and then makes targeted updates. The plugin's README describes its purpose as keeping CLAUDE.md aligned with the codebase and suggests it for periodic maintenance.